So that a framework is already in hand when a crisis arrives, the Bio-Research plugin's problem selection workflow sets aside about 1 day for work the researcher may not need yet. Three inversion strategies are reviewed, and their use against the project's likely obstacles is planned in advance. The day yields a quick-reference guide for crisis and a Problem Inversion Analysis of 1-2 pages. In Anthropic's scientific-problem-selection skill, this preparatory step is Skill 7, the Problem Inversion Toolkit, which forms Phase 8 of the Skill 9 Meta-Framework.